Mariam inherited a customer-service system in which a router passes conversations to several specialist bots. Her manager wants to know which of them could be removed, and she is nervous about touching working code before she understands it.

Anthropic's single-agent-loop-kit (GitHub repository anthropics/single-agent-loop-kit) is a starter kit for moving such a system toward one agent loop that loads skills and tools on demand. Its skill opens with Step 0: Audit, in the file `skill/steps/00-audit.md`. That step tells Claude to do three things: find every agent in the system, write down what it is, and give each one a verdict. Nothing changes in the code during this step, so Mariam can run the audit and leave her working system exactly as it is. The kit is a reference implementation that is not maintained.